**Expired, unreadable, zero data retention or nonexistent: one answer**

An ID that worked last month and an ID that someone made up can fail in exactly the same way. When a Claude Enterprise integration looks up one local session (a session from a user's machine) through the Compliance API, it cannot separate a session whose calls all expired from one that never existed. A session covered by zero data retention looks the same, as does one outside the organizations the key can read, other parent organizations included. All four come back from `GET /v1/compliance/apps/sessions/local/{session_id}` as 404 Not Found.